**Q: I'm running the fraud-detection skill from Anthropic's `anthropics/healthcare` repo. Does it matter which renderer I run first?**

Yes, the order is fixed. The skill, which screens Medicare and Medicaid claims and produces investigation referrals, tells Claude to render the per-provider packets first, then the dashboard, then the spreadsheet:

```bash
export FRAUD_OUT_DIR="<abs path from step 3>"
node "${CLAUDE_PLUGIN_ROOT}/skills/fraud-detection/scripts/render-packet.js" --all
node "${CLAUDE_PLUGIN_ROOT}/skills/fraud-detection/scripts/render-dashboard.js"
node "${CLAUDE_PLUGIN_ROOT}/skills/fraud-detection/scripts/render-xlsx.js"
```

Here `FRAUD_OUT_DIR` is the run's output directory, created in step 3 of the skill. Packets lead because the dashboard links a provider row to its packet only when that packet file already exists. Running `render-dashboard.js` before `render-packet.js --all` would leave provider rows without links to packets that had not yet been written.